Having a key ready in AWS KMS, Google Cloud KMS or Azure Key Vault isn't enough to attach it to a Claude Console workspace. Check the organization's access first: it comes from Enterprise Data Controls or from Enterprise Frontier Safeguards (EFS), which is in beta. Then check who is doing the work, since that person needs the Organization Admin role, or `roles/claude.admin` on Claude Models on Google Cloud (Anthropic managed). With both conditions met, the key can be attached as a customer-managed key (CMEK).